Publishing a plugin, setting which version members get, or changing who can use it are all changes that require one particular permission on the key used with Claude Enterprise's Plugins API. That permission is `write:plugins`. Viewing an organization's plugins falls under a separate one, `read:plugins`. In both cases the credential that carries the permission is an Enterprise Admin API key.